**From coding with Claude Code to agents for other work**

Someone who already relies on Claude Code for programming may want to put its agentic abilities to work on jobs outside software engineering. Anthropic names this person as the ideal audience for one set of notebooks, the Claude Agent SDK recipes in the `claude_agent_sdk` directory of the claude-cookbooks repository. One expectation comes attached: readers are assumed to know Claude Code at least to some degree before they begin.